**Pull request description: remove the fixed thinking budget from the Claude Sonnet 5 migration agent**

**Problem.** Our database-migration agent calls the Claude API with manual extended thinking, which assigns thinking a fixed token budget:

```text
thinking: {type: "enabled", budget_tokens: N}
```

Claude Sonnet 5 answers this with a 400 error. Claude Sonnet 4.6 had already deprecated the setting, and Claude Sonnet 5 removes it. Its replacement is adaptive thinking used together with the effort parameter.

**Changes.**

1. *The `thinking` field is deleted.* On Claude Sonnet 5, a request without the field runs with adaptive thinking, so nothing needs to take its place.
2. *Effort goes from `high` to `xhigh`.* Effort balances intelligence against token spend, and lower levels exchange capability for speed and cost. The default, `high`, suits most use cases. Multi-file schema rewrites are our hardest coding and agentic work, which is the case `xhigh` is recommended for.
3. *`max_tokens` is increased.* At `high`, `xhigh` and `max`, Claude Sonnet 5 needs spare room for thinking and tool calls, and on long tasks adaptive thinking can take a large share of the budget.

**Rejected alternative.** `thinking: {type: "disabled"}` also avoids the 400 error, but it turns thinking off entirely, and this agent depends on multistep reasoning.

**What reviewers should watch in staging.** If the new limit is still too tight, runs may come back as almost nothing but thinking, followed by a truncated answer and `stop_reason: "max_tokens"`. Either of two actions resolves that: raising `max_tokens` again or dropping to `medium` effort. We would raise the limit first, since `medium` trades away intelligence that these tasks need.